**C# here. Added a calendar MCP server to my agent and now sessions won't start, HTTP 400. Do I have to give up `limited` networking?**

No. Claude Managed Agents (beta) compares the host of every Model Context Protocol (MCP) server declared on the agent with the environment's networking settings, and under `limited` networking an unlisted host produces that 400. Either of two changes to the environment's networking fixes it.

You can add the calendar server's host to `AllowedHosts`. The field is `allowed_hosts` in the API, `allowedHosts` in Java and PHP, and `AllowedHosts` in Go too.

Or set `AllowMcpServers` to `true`, which switches the host check off. Elsewhere it is `allow_mcp_servers` (API), `allowMcpServers` (Java), `allowMCPServers` (PHP) and `AllowMCPServers` (Go).